A user whose Claude reply was cut off by a safety classifier may type a follow-up and be refused again. The cause is in the history that the app sends: the same model goes on refusing while the stopped exchange is still part of it. That exchange is the declined turn of a streaming refusal. Removing it from the history is one half of the cleanup, and replacing the partial text on screen with a message is the other half.